**Briefing for administrators: Claude Code auto mode**

**Status.** Auto mode is generally available in Claude Code for all users, according to Anthropic's update of July 10, 2026. It is a permissions mode in which Claude approves actions on the developer's behalf and a classifier checks tool calls for destructive behavior before they execute.

**Background.** Some developers already avoid approval prompts by using `--dangerously-skip-permissions`, a flag that bypasses Claude Code's permission checks. Anthropic's warning about that practice is direct: it can produce dangerous and destructive outcomes, and it should not be used outside of isolated environments. Auto mode was offered as a safer alternative for long-running work.

**Controls.** Anthropic's March 24, 2026 announcement described admin controls that differ by surface.

- For the CLI and the VS Code extension, an admin disables auto mode by setting the following in managed settings:

```
"disableAutoMode": "disable"
```

- For the Claude desktop app, auto mode starts out disabled. An admin who wants it available toggles it on using Organization Settings -> Claude Code.

**Known limits.** Anthropic acknowledges that the classifier can err in both directions. It may still let some risky actions through, for example when the user's intent is ambiguous, or when Claude lacks enough context about the environment to know that an action might create additional risk. It may also occasionally block actions that are benign. Anthropic said at launch that it would continue to improve the experience over time.